The Enterprise Admin Console doesn't wipe out a computer's Claude Code managed settings when a developer signs in to an organization managed there. Many of them persist: cloud credentials, proxy variables in `env`, model names, hooks, required versions, managed MCP servers, plugins, the default permission mode, `agent`, and `skillOverrides`. The default permission mode that carries over can be `bypassPermissions`, unless the admin turns on **Disable bypass permissions mode** on the console's **Capabilities** page. Before Claude Code 2.1.337, the default permission mode, `agent`, and `skillOverrides` stop applying at sign-in.